**Hard stop and context rot: two failures with one cause**

The hard stop on a 200K-token window and context rot on a 1M-token window were the two failure modes of the Claude Cookbook's baseline research agent (March 20, 2026), which ran without context management. A hard stop is the API rejecting the next request, ending the task mid-phase. Context rot is degraded recall of content that is still in a filling window. Both arose from the same problem: the context filled with hundreds of thousands of tokens of file content, most of it already processed and noted. Only the way the failure surfaced differed.